After inheriting a project from a colleague who changed teams, an operations analyst has no record of which documents the project sent to Claude. She wants to see what is there before changing anything. The beta Files API of the Claude API has an operation for this, List Files, which is a `GET` request to `/v1/files`:

```
GET /v1/files
```

She needs no file ID in the path, which suits her, since she does not have any yet. Two neighboring operations are easy to confuse with this one. `POST /v1/files` has the same path but is Upload File. `GET /v1/files/{file_id}` has the same method but is Get File Metadata, which concerns the one file whose ID replaces `{file_id}`. For listing, she combines `GET` with the bare `/v1/files` path.